**Booth numbers that blur on a giant floor map**

A trade show app uploads the full exhibition hall map and asks Claude Opus 5.6 which booth sits beside the café. The tiny booth numbers are crisp in the original file, yet the answers get them wrong.

The likely cause is downscaling. The Claude API may shrink an image that is too large, and small text can become harder to read. Claude 4.7 and later models accept 2,576 px on the long edge and 4,784 visual tokens (28×28-pixel patches); all other models accept 1,568 px and 1,568 tokens. The developer can resize the map first, crop it hall by hall, or do both.

The app also wants pixel positions for booths, where an unnoticed resize matters. Marking the image block with `"oversized_image": "error"`, an option of its `transformations` field, makes the API reject an oversized image with an error instead of shrinking it.